OpenTelemetry's `HTTPXClientInstrumentor`, Sentry's `httpx` integration, `respx`, `pytest-httpx` and `vcrpy` all observe or stub HTTP traffic by patching the `httpx` package. Version 1.x of the `anthropic` Python SDK sends its requests through the `httpx2` fork, so after the upgrade these libraries no longer see SDK traffic. They continue to import without error, which makes the loss silent: nothing fails loudly to flag it.